`File path must point to a .json file (marketplace.json)` is Claude Code's response when a local path passed to `marketplace add` names a file that is not a `.json` file. For a local plugin marketplace, meaning a catalog of plugins stored on disk, Claude Code takes two kinds of path. One is a directory holding `.claude-plugin/marketplace.json`, and the other is a direct path to a `.json` file. Point the command at one of those two targets.